**`planFilePath`: where a Claude Code hook edits a plan**

`planFilePath` is the field in the input of Claude Code's `ExitPlanMode` tool (the tool that asks the user to approve a plan) that gives the path to the plan file. A `PreToolUse` hook changes the plan by writing its edits to the file at that path. If the hook's `tool_input` includes `planFilePath`, Claude Code reads the file again once the hooks have run, and any plan content or path returned in `updatedInput` is disregarded.